**Questions and answers: operating self-hosted runners on Claude Code 2.1.328**

*Can I tell whether a wait belonged to a new session or a re-opened one?*
Yes. Claude Code 2.1.328 added `claude_code_self_hosted_orchestrator_session_queue_wait_by_reason_seconds` to the `/metrics` of the self-hosted runner's orchestrator so that the two kinds of wait can be told apart.

*How often did a session fail to get a runner?*
The orchestrator metric `claude_code_self_hosted_orchestrator_sessions_given_up_total` counts how often Anthropic gave up starting a runner for a session, broken down by cause.

*How does the `spawn-runner` hook learn about a session?*
Two flags arrived together. On `claude --environment`, `--metadata key=value` labels a session for that hook. On `claude self-hosted-runner orchestrator`, `--hook-label` hands chosen session labels to it.

*Which variable holds the session UUID?*
Since 2.1.328, `CLAUDE_RUNNER_SESSION_UUID` and `CLAUDE_CODE_REMOTE_SESSION_UUID` are both set, for the session itself and for its `checkout`, `post-session` and `spawn-runner` hooks.

*Do denied connectors stay denied on a runner?*
Entries in `deniedMcpServers` of the form `claude.ai <name>` were changed to apply to the named connector in self-hosted runner sessions and cloud sessions too.

*What happens when a repository's path is a symbolic link?*
A runner at `--capacity 1` refuses the session earlier than before when the path of a repository that the session pushes to is a symbolic link.

*Can sessions use a folder that I choose?*
The release added `--repository-folder` for runners at `--capacity 1`. It names the folder that sessions use for a repository in place of its path under the base folder, which can't be a symbolic link.